A design document that names what to revisit as the system grows, states its assumptions explicitly, analyzes trade-offs and contains diagrams in ASCII or described form is the output Claude is told to produce under one Engineering plugin skill. The document should be clear and structured, and the points to revisit are always required. The skill is `system-design`, which Anthropic publishes in the GitHub repository anthropics/knowledge-work-plugins.